**The 100,000-token default for clearing old tool results**

Once an AI agent's request to Claude passes 100,000 tokens, or a different count that the developer has chosen, the Claude API can swap the oldest tool results for a brief note stating that each one was removed. The newest few results are not touched, so Claude still reads them in full. The figure of 100,000 applies when the developer has picked no count. This behavior belongs to context editing, which is in beta.